# Retrospective: a month spent waiting for a decision that was never coming

**Background.** A retailer's support tool runs on Claude, and the tool's vendor asked the retailer to apply for Enterprise Frontier Safeguards (EFS), a beta offering. Applications go through the Verification Portal, Anthropic's program application site, by way of a link from the vendor.

**First delay.** The administrator received the link in the morning, then spent the afternoon asking which of three Claude organizations should apply. The link had lapsed, since it lasts about an hour. The company needed to choose the organization first, ask for a fresh link afterward, and file once for the whole company.

**Second delay.** On submission, a message said the organization wasn't eligible yet. The administrator took this as a pending state and watched for email. A submitted application shows **In review**. This message meant that the portal hadn't sent the application, so no decision would follow.

**Runbook changes.**

- Check for **In review** immediately after submitting.
- Expect Anthropic's decision by email. Reviews can take several weeks. Meanwhile, the application's page gives the expected timing and lists anything to answer or try again.
- Use the waiting period to prepare for the EFS program requirements, which can take time to meet.
- Read the decision status **Not eligible yet** as a separate outcome: the application wasn't approved, or the approval ended. When the page says when the company can reapply, wait until then and click **Apply again**. When it gives no such time, click **Contact support**.